A startup CTO has a working prototype in Claude Code and now needs finer control for a production release, without spending months on plumbing. Outtake faced the same step with its Recon Agent, an autonomous cyber investigator, and moved to the Claude Agent SDK.

Jack Hayford, engineering lead for Outtake's agent platform, explained the choice: “We really liked the patterns that Claude Code had introduced, but we needed additional access to the lower level primitives, which we weren't trying to build ourselves.”

According to Anthropic's July 22, 2026 article, the team carried its skills and patterns over from Claude Code, so it didn't drop any velocity. The SDK gave it tighter control over the agent's memory, context, and file system, and the team did not have to reinvent the agent loop or session handling.